Four chapters sit in the middle of Anthropic's course on prompting Claude, between its Beginner and Advanced material. Thinking step by step is taught in Chapter 6 under the name Precognition. Before it come Separating Data from Instructions (Chapter 4) and Formatting Output & Speaking for Claude (Chapter 5), and after it comes Using Examples (Chapter 7). The Prompt Engineering Interactive Tutorial in the GitHub repository anthropics/courses groups these four as its Intermediate level.